**Are `tool_use` and `pause_turn` errors?**

*My agent loop on the Claude API aborts on any `stop_reason` other than `end_turn`, since I figured everything else is a failure. Now I keep seeing `tool_use` and sometimes `pause_turn`. What's going wrong?*

Nothing is failing, but your loop is quitting too early. The `stop_reason` field explains why the model stopped generating, and both of these values leave the work open to continue. When it is `tool_use`, Claude wants to call a tool, so your application should execute that tool and carry on with the conversation. When it is `pause_turn`, the model has paused and can be resumed, something you meet in agentic flows. Give each of the two values its own branch in the loop instead of routing them to your error handler.